`stop_reason: end_turn` on a `session.thread_status_idle` event is the fourth step in a typical advisor consultation in Claude Managed Agents (beta), where the primary thread asks an advisor model for guidance mid-turn. The usual order is:

1. `session.thread_created`
2. `session.thread_status_running`
3. `agent.thread_message_received`, carrying the advice
4. `session.thread_status_idle`
5. `session.thread_status_terminated`

Step 3 is not guaranteed to come before steps 4 and 5, so the idle and terminated events do not prove that the advice was delivered.